**Q: My Xsolla headless shop works in sandbox. Is going live with the Xsolla AI Toolkit only a matter of switching a flag?**

Switching flags is one step among several. The skill named production in the Xsolla AI Toolkit, a plugin in the Claude marketplace, takes an Xsolla headless shop from sandbox to live production payments. Its listed coverage includes the licensing agreement, the tax interview, flipping the sandbox flags and token mode, and deploying a public HTTPS storefront and webhooks. Going live therefore involves business steps, namely the agreement and the interview, along with the technical changes to configuration and deployment.